**Q: So /alts-brief gives me markdown by default, and I only get Word or PDF if I ask for it?**

Correct. In the /alts-brief skill from Anthropic's Claude for Financial Advisors plugin, markdown is the first-pass deliverable. Claude is told to ask whether the advisor wants a .docx or .pdf and to create one only on request, and the skill's stated reason is that heavy formats are materially slower.

One situation delays even that offer. Where a same-date data conflict is open, its blocking question comes first in the chat close, ahead of the usual follow-up directions and questions. The format question waits for the advisor's answer, because a draft is not converted to .docx or .pdf.